Engineers and engineering leaders who build agents for buying and selling online, or other consumer-facing agents, are the audience Ali Shazal and Matthew Koen had in mind for their September 2, 2026 article. They move from architecture to latency and cost, then finish with production concerns, namely memory, safety, evals and how to scale the work across an organization. Anthropic published the three-part piece under the Claude Platform with the title "A guide to the anatomy of effective commerce agents."